So that Claude would run into blocked actions less often, version 0.3.353 of the Claude Agent SDK for TypeScript began letting it see what is blocked. Claude is shown the patterns in `disallowedTools` along with the block rules defined in settings, whichever provider the session uses. The permission mode in which this happens is `auto`.